After a successful trial, a developer at a hotel group made the expense-report plugin mandatory for everyone. Oddly, the original trial users are the ones who don't have it forced on.

This follows from how installation settings work in the Claude Enterprise Plugins API. For an organization-owned plugin, a group's setting replaces the organization-wide value for that group's members and does not add to it. With the organization-wide value at `required` (installed, cannot be removed) and the Pilot group holding `available` (installable on request), Pilot members get `available`.

Moving a plugin from a pilot group to the whole organization takes two steps, in this order:

1. Set the organization-wide value with `POST /v1/organizations/plugins/{plugin_id}/installation_settings/{target}`.
2. Remove the group's setting with `DELETE /v1/organizations/plugins/{plugin_id}/installation_settings/{target}`.